For a long time, the payroll team at a staffing firm has maintained its own set of test cases for its payroll assistant. Now that assistant is being absorbed into the company's main agent, and the team's analyst asks whether the tests should be thrown away. Anthropic's single-agent-loop-kit says to keep them. In a fold, a subagent's knowledge becomes a skill and its API calls become tools the main agent calls directly. If the subagent had its own eval, that eval is pointed at the main agent and kept next to the skill. It is now the skill's eval, and the owning team keeps running it. This matches the ownership the kit describes for a healthy system: one small team owns the system prompt and the shared eval, and each domain team owns its skills.